Changing a value nested inside a request union (a struct where only one `Of`-prefixed variant field is non-zero) is done through a pointer in the Anthropic Go SDK. The property may not be there, so test the pointer against nil before writing to it. The pointer comes from methods on the union struct, which in this illustration are `GetOwner()` followed by `GetAddress()`:

```go
animal := AnimalUnionParam{
	OfCat: &Cat{
		Name: "Whiskers",
		Owner: PersonParam{
			Address: AddressParam{Street: "3333 Coyote Hill Rd", ZipCode: 0},
		},
	},
}
if address := animal.GetOwner().GetAddress(); address != nil {
	address.ZipCode = 94304
}
```